Being on the claude.ai Team plan does not give an organization the Admin API; it isn't available there. The route for a company is its Claude Console organization, if it has one, because the Admin API works with that organization. Someone holding only an individual Claude Console account faces a different block: no Admin API key can be created until an organization is set up, which happens on the Console's Organization settings page, `platform.claude.com/settings/organization`.